An ice cream cart franchise meters usage per vendor by recording only the numbers on Claude's last reply, and it treats the earlier lookup step as already covered.

A Claude Messages API tool loop consists of separate requests, and each response reports its own `usage` object with `input_tokens` and `output_tokens`. The second request repeats the conversation, so it is billed for the tool, the question, the tool call and the tool result. Input grows as a consequence.

Anthropic's `get_weather` example on `claude-opus-5-6` shows this for the first response:

```json
{ "input_tokens": 610, "output_tokens": 74 }
```

And this for the second:

```json
{ "input_tokens": 720, "output_tokens": 41 }
```

Input climbs from 610 to 720 tokens, while output is 74 and then 41. The franchise's meter should read `usage` from both responses to see what one vendor question consumed.